Claude Haiku 5.5, Claude Sonnet 5.6 and Claude Sonnet 5.5 are the full Haiku and Sonnet lineup for mid-conversation system messages, which add system instructions partway through a conversation, on five platforms: Amazon Bedrock (bedrock-runtime, through InvokeModel only), Claude Platform on AWS, Claude Models on Google Cloud (Google managed), Microsoft Foundry (hosted on Anthropic) and Microsoft Foundry (hosted on Azure). No other Haiku version and no other Sonnet version is listed on any of them.